**Q: Deal Desk `lib/` folder: which file turns agent events into chat bubbles, and which sets up the API client?**

`lib/chat.ts` is the reducer that converts Claude Managed Agents events into chat messages for the Deal Desk UI. The Anthropic client lives in `lib/anthropic.ts`, which also looks up IDs from `.env`. Those IDs are written into `.env` by the workshop's provisioning scripts in `bin/`. Both files are the same in the `starter/` and `solution/` apps of Deal Desk (anthropics/cwc-workshops, `production-ready-agent`), because only the route handlers under `app/api` differ between the two.